Withdrawing npm's permission to run Claude Code's install scripts has a delayed cost on npm 12: after the next update, `claude` again fails with `Error: claude native binary not installed.` If you accept that, there are two ways to undo the user-level `allow-scripts` setting. To keep other packages allowed, save the list again with `@anthropic-ai/claude-code` left out. To clear the list entirely, run:

```bash
npm config delete allow-scripts --location=user
```